**Q: My MCP App switches to a wide three-column layout whenever the display mode is `fullscreen`. In Claude's side panel it looks crushed. Shouldn't the panel report its own mode?**

It doesn't. When your MCP App sits in Claude's side panel (the placement beside the conversation on web and desktop), it reads `fullscreen` as its display mode, exactly as it would in true full screen. The mode alone can't tell you how much room you have.

Base the layout on the container's size instead. The panel opens at about half the chat area's width by default and users can narrow it to about 320px, so three columns often won't fit. Container queries let you show the columns only when the container is wide enough for them.